**I'm a one-person business and I'm curious what Qonto's AI actually does for someone like me. Is there a concrete example with time saved?**

Anthropic's Qonto case study describes one solo entrepreneur who hands over two or three new clients a day to Qonto's operator agent. The operator is the agent in the Qonto banking app that takes on high-frequency admin work, and it runs on Claude. For this entrepreneur, it does two jobs in one go: it creates the client and drafts the invoice. The reported result is half a day of admin given back to him every month. That figure is one customer's experience and not an average. As with other Qonto invoices drafted by the agents, the customer confirms before anything is sent.